A team with one service in Go and another in C# installs a Foundry-specific Anthropic package in each before calling Claude in Microsoft Foundry. On the Go side the command is `go get github.com/anthropics/anthropic-sdk-go/v2/foundry`, followed by `go get github.com/Azure/azure-sdk-for-go/sdk/azidentity` if that service uses Microsoft Entra ID authentication. On the C# side a single command adds the package, whose name is `Anthropic.Foundry`:

```bash
dotnet add package Anthropic.Foundry
```